Beekeepers in a regional cooperative ask an agent about hive inspections, and each conversation runs in its own container that boots with `ant beta:worker run`. The developer now wants the agent's saved notes synced on settings other than the defaults.

Claude Managed Agents (in beta) handles this in self-hosted sandboxes by changing the entrypoint. When a sandbox needs non-default memory sync settings or must serve custom tools, an SDK program replaces the CLI command. It constructs `EnvironmentWorker` and calls `handle_item()` in Python, `handleItem()` in TypeScript, or `HandleItem()` in Go:

```python
async with AsyncAnthropic() as client:
    worker = EnvironmentWorker(client, workdir="/workspace")
    await worker.handle_item()
```

The spawn script that launches the container can stay as it is, since the method reads the same `ANTHROPIC_*` variables that the script forwards. The client gets no credential. The worker authenticates with the secret that Anthropic issues on the claimed work item for that session.